**Q: I committed `"autoContinueAtUsageLimit": true` to our repo's `.claude/settings.json` so everyone's Claude Code resumes after a usage limit. Now it seems to be off for people. What happened?**

The repository file caused it. Claude Code reads `autoContinueAtUsageLimit` (v2.1.234 or later) from three places only: user settings in `~/.claude/settings.json`, the `--settings` flag, and managed settings that your organization deploys. A project or local file isn't simply skipped, though. When none of those three sources sets the key, its presence in `.claude/settings.json` or `.claude/settings.local.json` turns automatic continue off.

Delete the key from the repository file. The default is already `true`, so sessions stopped by a claude.ai usage limit will wait and resume after the reset. Anyone who wants an explicit value should put it in user settings.